# Questions about `null` and `anthropic:unknown` in chat and session tags

These answers apply to `tags.claude_apps`, which carries chat and session tag values in reports from the Usage and Cost Analytics API (Claude Platform, beta header `analytics-usage-cost-2026-08-24`).

**Our tag is required. Why does any row lack a value?**
Rows without a value are expected for required tags too. Every incognito chat contributes to them, as does any other chat or session with no value for the tag. So do apps that don't let members set tags.

**A member tagged a chat and then moved it into a project. Where did the value go?**
If the project had no value for the tag, usage in that project is reported as `null`, regardless of the value that the chat or session held before the move. Usage that took place in a project without the project being recorded is `null` as well.

**Can a correctly tagged chat still add to the `null` rows?**
It can, in two ways. The app might not send the tag with some of the usage. A claude.ai Research run also puts part of its cost in the rows with no value, even when the chat has a tag.

**How does `anthropic:unknown` differ from `null`?**
With this prefix, a value was sent: the member's Claude app supplied one that matches none of the tag's values.

**How do we find the right value for those rows?**
Ask the people behind the usage. To identify them, filter by the text displayed in the row, and replace the tag grouping with a grouping by `actor`.